# How to Send Custom Frames with the Zoom Video SDK on Windows

These steps follow the "Send Raw Video" C++ example in the Zoom plugin of Anthropic's knowledge-work-plugins repository.

1. **Declare the class.** Include `zoom_video_sdk_interface.h`, write `USING_ZOOM_VIDEO_SDK_NAMESPACE`, and derive from `IZoomVideoSDKVideoSource`. Override `onInitialize`, `onPropertyChange`, `onStartSend`, `onStopSend` and `onUninitialized`.

2. **Prepare the pictures.** Take video from a file, a camera or code that generates it, and convert it to YUV420 (I420), a layout with separate Y, U and V planes.

3. **Keep the sender.** `onInitialize()` hands over an `IZoomVideoSDKVideoSender`, the object through which frames reach participants. Store the pointer, and reset it to `nullptr` in `onUninitialized`.

4. **Send on a worker thread.** The example controls its thread with a `std::atomic<bool>` flag named `m_sending`:

```cpp
void VideoSource::onStartSend() {
    m_sending = true;
    m_sendThread = std::thread(&VideoSource::SendLoop, this);
}

void VideoSource::onStopSend() {
    m_sending = false;
    if (m_sendThread.joinable()) {
        m_sendThread.join();
    }
}
```

The destructor clears the flag and joins the thread in the same way.

5. **Push each frame and check the result.** Inside the loop, pass the three plane buffers, the dimensions, the Y plane's size and a rotation value:

```cpp
ZoomVideoSDKErrors err = m_sender->sendVideoFrame(
    yBuffer,
    uBuffer,
    vBuffer,
    m_width,
    m_height,
    ySize,
    0  // rotation
);

if (err != ZoomVideoSDKErrors_Success) {
    std::cout << "sendVideoFrame error: " << err << std::endl;
}
```

After frames are delivered through `sendVideoFrame()`, participants in the session see the custom video.